`WebFetch(domain:...)` rules are Claude Code permission rules that name a domain to allow or deny. When these allow and deny rules apply to the sandbox, Claude Code adds their domains to `sandbox.network.allowedDomains` and `sandbox.network.deniedDomains`, the lists that pre-allow and block outbound traffic from sandboxed commands. The addition happens only under that condition.